Four situations on Claude Platform point toward the same starting strategy: an early prototype, an application with strict latency limits, a project where cost matters a great deal, and a large volume of straightforward tasks. Each fits the efficiency-first approach, which implements with Claude Haiku 5.5 at the outset. Developers who take this route iterate quickly and spend less on development, and many common applications often need nothing more.